**How can my client tell how many workflow runs are still in flight in a Managed Agents session? I can't find a call that returns them.**

No endpoint lists runs in Managed Agents (beta), so track them from the session's events. Keep a set of run IDs: add `event.workflow_run_id` when `workflow_run.created` arrives and remove it on `workflow_run.status_ended`. A `workflow_run.error` does not end a run, so leave the set alone for that event.

Python, inside `match event.type`, with `open_runs: set[str] = set()`:

```python
case "workflow_run.created":
    open_runs.add(event.workflow_run_id)
case "workflow_run.status_ended":
    open_runs.discard(event.workflow_run_id)
```

TypeScript does the same with `const openRuns = new Set<string>()`, calling `openRuns.add(event.workflow_run_id)` and `openRuns.delete(event.workflow_run_id)`. After a reconnect, rebuild the set by listing the session's events with `types[]` set to those two event types.